A tech lead joining a team wants to see how an unfamiliar codebase fits together and to mark up the parts she would change. The Playground plugin in Anthropic's claude-plugins-official GitHub repository covers this with its playground skill, which builds self-contained HTML files that pair interactive controls with a live preview and a prompt the user can copy back into Claude. One of the skill's templates, code-map.md, is the one for her case. It is meant for playgrounds that visualize codebase architecture: how components relate to each other, how data flows, layer diagrams and overall system architecture. The code map also supports interactive commenting, so her feedback on individual components is gathered in the playground itself while she explores the diagram.